**Is `/debug` just a hardcoded command like `/clear`?**

*I've been treating everything that starts with a slash in Claude Code as the same kind of thing. But `/debug` and `/code-review` seem to read my files and improvise. What's going on?*

Those two are bundled skills, which work differently from built-in commands. A built-in command such as `/clear` runs fixed logic. A bundled skill is a prompt-based playbook that ships with Claude Code: it hands Claude a detailed prompt, and Claude orchestrates the work from there. That is why a bundled skill can spawn agents, read files, and adjust its approach to your particular codebase. `/batch`, `/code-review`, `/debug`, and `/loop` are all examples of bundled skills in Claude Code.